**Q: In Python I call `client.beta.sessions.events.send()`. I searched my traces for `anthropic.beta.sessions.events.send` and found nothing. What are the event spans called?**

Drop `beta`, because OpenTelemetry span names for requests leave it out. Your call produces `anthropic.sessions.events.send`. The Sessions API has three event endpoints, each with a span from the Anthropic SDK and from the Claude API:

| Span | Endpoint |
| --- | --- |
| `anthropic.sessions.events.send` | `POST /v1/sessions/{session_id}/events` |
| `anthropic.sessions.events.list` | `GET /v1/sessions/{session_id}/events` |
| `anthropic.sessions.events.stream` | `GET /v1/sessions/{session_id}/events/stream` |

Sending and listing use the same path with different HTTP methods, and streaming adds `/stream`.